**The prompt before Claude touches a simulated phone**

Noor, a designer prototyping a museum guide, asks Claude to run her app and check the map screen. A request for permission appears, and she wants to know what she is agreeing to.

The first time Claude uses a given iOS simulator, Claude Code Desktop asks for consent. That consent covers controlling that device and taking screenshots of it, and the screenshots are sent to Anthropic. In Bypass permissions mode, the app might not ask. To take away Claude's simulator tools, Noor turns off simulator access in the desktop app's settings.

This applies to the iOS Simulator pane, in public beta on macOS for Pro, Max, Ultra, Team, and Enterprise plans, except Enterprise organizations with a HIPAA configuration enabled. A third-party provider rules it out.